**Q: I'm new to the Compliance API and found an event about a "user profile" being attached to a workspace. What does it mean, and what does it tell me?**

That event is the `platform_workspace_user_profile_attached` activity in the feed at GET `/v1/compliance/activities`. It records that a user profile was attached to a workspace, with a practical consequence: inference requests served by that workspace must name that profile.

Two string fields identify what was linked. `user_profile_id` is the tagged ID of the attached profile, and `workspace_id` identifies the workspace it was attached to. To list only these events, filter by type:

```
GET /v1/compliance/activities?activity_types[]=platform_workspace_user_profile_attached
```